Each morning Priya, an operations coordinator at a logistics firm, wants a short list of spending increases still waiting for a decision. Her current report mixes those with months of requests that were already granted or turned down.

The `status[]` query parameter fits this need. It belongs to the Claude API's List Spend Limit Increase Requests endpoint, `GET /v1/organizations/spend_limit_increase_requests`, and it is an optional array of `SpendLimitIncreaseRequestStatus` values. Three values are allowed: `"approved"`, `"denied"` and `"pending"`. For her morning list, Priya passes `pending` in `status[]`. Because the parameter is an array, a separate report of settled requests can pass both `approved` and `denied`. Leaving `status[]` out returns requests of all statuses, which explains the mixed report she has been getting so far.